**Q: Hi, first migration for me. We're going from Claude Haiku 4.5 to Claude Sonnet 5.6, and two teams with separate accounts share a database of saved chats. Can either team continue any chat?**

Only with a loss, unless the accounts are linked. Claude Sonnet 5.6's thinking blocks, which hold the model's reasoning from earlier turns, work only in the account that produced them or in a linked account. In any other account, the API drops them.

Replay each stored conversation through its original account, which means keeping track of the account that each chat came from. This restriction is a change for anyone migrating from Claude Haiku 4.5, Claude Sonnet 5, Claude Sonnet 4.6, Claude Sonnet 4.5 or Claude Sonnet 4.